Two sellers join a logistics firm in the same week that another one leaves. The person who administers the sales tools has to bring the newcomers in, give one of them different access, and make sure the departing rep is no longer in any assignment group.

The LeanData MCP handles this under managing BookIt users. The plugin, listed in the Claude marketplace, connects Claude to LeanData Orchestration and Scheduling, and it lets admins do three things with BookIt users: invite reps, change their product access, and offboard them from every pool.

So the admin asks Claude to invite the two new reps, to change product access for the one who needs it, and to offboard the departing rep from every pool. According to the plugin's listing, Claude does the reasoning and LeanData enforces the company's rules and permissions throughout.